**Q: Which folders go in a Claude for Government plugin package, and what can each one hold? Mine currently has `Skills/` with a capital S.**

Rename it to `skills/`, because the fixed folders are all lowercase and case-sensitive. `commands/` and `agents/` take `.md` files. `hooks/` and `monitors/` take `.json` files. `skills/` takes text files in these formats: `.md`, `.txt`, `.json`, `.yaml`, `.yml` and `.csv`. `.claude-plugin/` holds the manifest, `plugin.json`, and an optional `icon.png`.

The root of the package can also hold files such as `README.md`, `LICENSE` and `CONNECTORS.md`. Other text files in those same formats are accepted at the root or in folders of your own, while any other file type anywhere in the package is rejected.